**`hooks.json declares PreToolUse/PermissionRequest` (Claude Code plugins)**

Claude Code reports `hooks.json declares PreToolUse/PermissionRequest` for a plugin's `hooks.json`, the file that declares the plugin's hook events. `PreToolUse` and `PermissionRequest` are the events that the message names. The fix concerns where the events sit in the file: open the plugin's `hooks.json` and put the events under a key named `hooks`.